How much can a single call hold? An architecture studio is building a design-review helper that bundles a long written brief with many renderings, and its developer needs a rule for when to split the upload.

On Claude Models on Google Cloud (Google managed), two separate ceilings apply. One is the context window, measured in tokens: 1M tokens for Claude 4.6 and later models and for Claude Mythos Preview, and 200k tokens for other Claude models. The other is measured in bytes: Agent Platform limits request payloads to 30 MB.

A check on tokens alone isn't enough for this helper. With large documents or many images, a request might reach 30 MB before it reaches the token limit, so the splitting rule should test payload size as well as token count.